A finance director is offered an assistant that writes database queries on request. She asks what must be in place before she can believe the output, and how long the hookup takes.

Piers MacDonald, CTO at the EDI platform Orderful, answered both points for his company in Anthropic's Claude Tag guide for startups (November 13, 2026). Claude Tag is Claude working in Slack, connected to a team's tools. MacDonald gave three reasons for Orderful's trust: "a semantic layer constrains the SQL, CI gates the builds, and there’s a process for agreeing on definitions." The semantic layer encodes agreed definitions and metrics.

He added a warning: "Without those, you get confident-looking wrong answers."

On timing, he said that connecting Claude Tag took under 30 minutes once those guardrails were in place. The figure describes only the connection step at Orderful, which came after the guardrails existed.